Developers who want Claude's tool calls executed for them, without invoking each tool by hand, can use the tool helpers of the Anthropic TypeScript SDK. These helper functions produce runnable tools, and the validation can be written in JSON Schema, Zod or Standard Schema. Automatic invocation comes from a method in the beta namespace, `anthropic.beta.messages.toolRunner()`, which takes the runnable tools in its `tools` param.